Microsoft Foundry lets a developer trace Claude Messages API requests with OpenTelemetry on any model. A trace is the full record of one request, useful for debugging failures or tracking token spend and latency. Managed Agents is not among the APIs listed with OpenTelemetry support on Microsoft Foundry. For traced Managed Agents sessions, the listed platforms are the Claude API, Claude Platform on AWS, and Claude Models on Google Cloud (Anthropic managed).